With the Type plugin added, Claude can act inside the user's Type workspace, which is a shared space where teams build on each other's AI work. The plugin's Claude marketplace listing names three kinds of action: creating and updating shared documents, building apps and dashboards, and setting up recurring workflows.